**Switching over by hand on an older install**

A nonprofit's administrator, Aileen, enabled sign-in through the organization's identity provider for the donor database connector. Grant writer Paul, who signed in to it with a click last month, is still on his own sign-in. His Claude Desktop is newer than 20.10192.0 but older than 20.24353.0.

On versions before 20.24353.0, with **Auto-connect with your identity provider** (`oauth.enterpriseManaged`) on for a managed MCP server set to **Bring your own client**, a user who already signed in with a click keeps that sign-in while it lasts. The automatic move to the provider's account comes with 20.24353.0.

To change now, Paul opens the server's page, clicks **Disconnect**, and then clicks **Connect**. Claude Desktop asks the identity provider first and opens the browser only if that sign-in doesn't work.